**Claude Haiku 5.5 and thinking block compatibility**

Claude Haiku 5.5 writes thinking blocks that almost every model with preserved thinking can read; the two exceptions are Claude Fable 5.1 and Claude Mythos 5.1. Preserved thinking controls which reasoning from earlier turns a Claude model can use. The reverse direction is narrow. Haiku 5.5 can't read blocks from Claude Fable or Claude Mythos models, Claude Opus 5.6, Claude Opus 5.5, Claude Opus 5, Claude Sonnet 5.6, or Claude Sonnet 5.5. It does read its own blocks.